**Keeping plugins installed when a marketplace changes location**

Users of Claude Desktop on 3P (third-party deployments) lose the plugins they installed from a marketplace when its `allowedPluginMarketplaces` entry gets a different `repo`, `url` or `path`, because the app treats that edit as a removal. Editing `ref` has no such effect. A safe move deletes the old entry and, in that one change, gives the new entry the old manifest name with identical letter case. Same-named plugins then normally survive, although exceptions exist. The name goes in `expectedName`, which should stay set afterward.

```json
{
  "source": "git",
  "url": "https://git.example.com/moved-plugins.git",
  "expectedName": "Team-Plugins"
}
```